There is no need to switch IDs just because Enterprise Frontier Safeguards (EFS) setup on Claude Platform generated a fresh user profile. Ask instead whether one of your existing profiles has approval to cover the whole application. If one does, its ID is the one to keep sending in the `anthropic-user-profile-id` header. A single approved profile is what the whole-application path needs, and the profile that already holds the approval meets that need.